**The life of an input file in Claude Managed Agents, traced through the Anthropic Java SDK**

A local file passes through three stages on its way into and out of a Managed Agents session: upload, attachment and detachment. Each stage has its own call and its own identifier.

Upload comes first. `FileUploadParams.builder().file(...)` takes a `java.nio.file.Path` as it is, and `client.beta().files().upload(...)` returns an object whose `id()` is the handle that session resources point to.

```java
var file = client.beta().files().upload(FileUploadParams.builder()
    .file(Path.of("data.csv"))
    .build());
```

Attachment can happen at creation. The session needs an existing agent and an environment, and `.addResource(...)` mounts the upload at a path:

```java
var session = client.beta().sessions().create(SessionCreateParams.builder()
    .agent(agent.id())
    .environmentId(environment.id())
    .asyncTools(BetaManagedAgentsSessionAsyncToolsEnabledParams.builder().build())
    .addResource(BetaManagedAgentsFileResourceParams.builder()
        .fileId(file.id())
        .mountPath("/data.csv")
        .build())
    .build());
```

A file may also be attached to a session that is already open, through `resources().add(...)`. That call returns a resource whose `resource.id()` looks like `"sesrsc_01ABC..."`. The file now has two IDs. `file.id()` names the upload and is used to attach it. `resource.id()` names the attachment, and detachment through `resources().delete(...)` expects that second value.

These stages are spread over different parts of the client. Uploading and listing files belong to `client.beta().files()`. Adding, listing and deleting a session's resources belong to `client.beta().sessions().resources()`. Downloading a file sits on `client.files()`, without the `beta()` step, which is easy to overlook when every neighbouring call includes it.